Typical tool usage patterns, access frequencies and data volumes can be identified by monitoring that observes an AI agent's behavior and builds statistical baselines from it. One tier lower, the approach is to write down intended capabilities and access patterns, set boundaries that should raise alerts, and review and update these definitions as agent functions change. Anthropic's Zero Trust for AI agents guide assigns the statistical method to its Enterprise tier of baseline establishment and the manual method to Foundation.